An operations manager at a marketing firm on Claude Enterprise notices that a copywriter's spending cap is higher than it was last week. No administrator remembers changing it, and she wants to know why it moved and whether it will stay there.

The read-only `auto_raise` attribute of the `anthropic_beta_spend_limit` resource, in the Anthropic Terraform provider (public beta), can answer this. It describes the automatic raise on the limit, or is `null` if the limit has none. A raise is set when the member's spend-limit increase request is approved automatically. Only a Claude Enterprise member's per-user limit can have one.

If `auto_raise` is filled in for the copywriter's limit, the higher figure is temporary: Anthropic reverts the limit some time after the raise's `expires_at` datetime. The attribute cannot be set in configuration, so she reads it rather than editing it.